A furniture retailer converts supplier descriptions into neatly structured product records with Claude Opus 4.7. The developer turned the model up as far as it goes, to be safe. Costs jumped, the records barely improved, and the model labors over simple fields.

The setting involved is `output_config.effort`, the Messages API control for how many tokens Claude spends, and the chosen value was `max`. On Claude Opus 4.7, `max` should be kept for frontier problems. For most workloads it brings significant extra cost and only relatively small quality gains. On some structured-output tasks, or tasks that depend less on intelligence, it can cause overthinking.

The fix is a lower level. `medium` suits cost-sensitive workloads on this model, and `max` is justified only when evals show measurable headroom at `xhigh`. In the Python SDK's `client.messages.create` call:

```python
output_config={"effort": "medium"}
```